**Decision guide: does the Zite plugin for Claude list a tool for the job?**

Zite appears as a plugin in the Claude marketplace on claude.com under the tagline "Manage and query your Zite data", and the listing includes an "Add to Claude" link. The questions below check common database and record-writing jobs against the tools that the listing names.

**Is the job to see or add databases?** Three tools work at the database level. They are `list_databases`, `get_database` and `create_database`.

**Is the job to change or remove a database?** The tool list has no match. Neither an update tool nor a delete tool for databases appears in it.

**Is the job to write a single record?** All three operations are listed: `create_record` adds a record, `update_record` changes one and `delete_record` removes one.

**Is the job to add or change many records?** Two bulk tools apply, `bulk_create_records` for new records and `bulk_update_records` for existing ones.

**Is the job to delete records in bulk?** No bulk delete tool is listed. The only tool for deleting records that the listing names is `delete_record`.

Among these jobs, three have no dedicated tool in the Zite plugin's list: updating a database, deleting a database and deleting records in bulk.